**Q: Claude labels each eval output correct/incorrect. Overall score?**

Take the percentage of 'correct' labels. The Claude Cookbook recipe "Building evals" (March 3, 2024) does it in Python by running its grader over each output and question pair:

```python
grades = [
    grade_completion(output, question["golden_answer"])
    for output, question in zip(outputs, eval, strict=False)
]
print(f"Score: {grades.count('correct') / len(grades) * 100}%")
```

In this code, `eval` is the list of questions and `outputs` holds the completions being tested. Each question's `golden_answer` describes what a correct answer must contain. `grade_completion(output, golden_answer)` sends an output and that description to Claude and returns the string 'correct' or 'incorrect'. Since the grades are strings, the code uses `grades.count('correct')` to tally them. Two 'correct' labels out of three give about 66.67%.